`client.beta.messages.count_tokens(...)` in the Anthropic Python SDK calls the Claude API token counting endpoint, which supports context management. Given a `context_management` configuration and the `context-management-2025-06-27` beta header, it previews how many tokens a prompt will use after context editing, the beta feature that clears older content such as tool results on the server.

```python
response = client.beta.messages.count_tokens(
    model="claude-opus-5-6",
    messages=[{"role": "user", "content": "Continue our conversation..."}],
    betas=["context-management-2025-06-27"],
    context_management={
        "edits": [
            {
                "type": "clear_tool_uses_20250919",
                "trigger": {"type": "input_tokens", "value": 30000},
                "keep": {"type": "tool_uses", "value": 5},
            }
        ]
    },
)
```